A participant who enters a Zoom Video SDK session late gets none of the custom commands that others exchanged before they arrived. The reason, noted in the Zoom plugin's Web example in Anthropic's knowledge-work-plugins repository, is that nothing stores those commands for later delivery. This lack of persistence is a property of the command channel, the SDK's mechanism for custom data exchange within a session.